As a sandbox runtime for self-hosted Claude Managed Agents on Kubernetes, `runc` is the fallback. It is the standard container runtime, and it is meant for nodes that can run neither gVisor nor Kata. Anthropic recommends one of those two sandboxed runtimes instead. The reason is the kernel: under `runc`, the commands that agents run share the node's kernel. A flaw in that kernel can give an agent control of the node and of every pod on it.